`jwks_uri` is a URL in the OpenID Connect discovery document of an Idira Secure Workload Access (SWA) trust domain, and requesting it must return a `keys` value that isn't empty. Anthropic needs those public keys for Workload Identity Federation with the Claude API. Fetch the document with no credentials, from outside your network, using your own tenant subdomain and trust domain:

```bash
curl -sS "https://acme.secretsmgr.cyberark.cloud/api/swa/trust-domains/prod.example.com/.well-known/openid-configuration"
```

Confirm too that the document's `issuer` is exactly your issuer URL before you request `jwks_uri` the same way.